**Q: I came across something called grtwo-docs while browsing Claude plugins. What is it for?**

grtwo-docs is a plugin listed in the Claude marketplace on claude.com. Its purpose is to let you publish and manage shareable documents directly from Claude, so you don't have to leave the conversation to get a document online. According to its listing, you can publish Markdown or HTML and get back a link to pass along. The management side covers listing your documents, retrieving their content, updating titles and body text, and deleting documents you no longer need. You connect it with OAuth through a grtwo-docs account, and it requires a Pro or Pro Plus subscription.